**Q: Can staff ask Claude itself whether a task is allowed under our rules? And what if we haven't written an AI policy yet?**

With the Claude for Nonprofits plugin, a staff member can ask "Can I use Claude for this?" and receive an answer based on your organization's own AI policy. If no policy exists yet, Anthropic points to a Claude Academy tutorial titled "Claude for Nonprofits: Data handling and your AI use policy." It is aimed at admins, and it explains how Claude handles their data and how to draft and roll out a simple AI use policy.